An Enterprise Admin API key is the credential that a program uses to manage a Claude Enterprise organization, the kind of organization administered in claude.ai. This key doesn't expire. It has no end date that forces a renewal, so an administrator who wants a different key in service replaces it: create a new key, switch the program to it and check that calls succeed, then delete the old key.